**Finding lifetime, issuer, role and organization in a session token**

Session tokens in Claude Code self-hosted environments (public beta, Team and Enterprise plans) last four hours by default and never more than eight. The expiry is a Unix timestamp in `exp`, and the issue time is one in `iat`. The fixed issuer value `ccr` appears in `iss`, and the fixed role `session_worker` appears in `ccr:role`. The session, written as `ccr:session:<session_id>`, is in `sub`. Your Anthropic organization ID is in `ccr:org_id`, and the token's unique identifier is in `jti`.